An astronomy-club app has an agent, running on the Claude API, that can call a search tool. The developer wrote fifty test questions about upcoming launches and this week's sky events, each passing only if the agent searches. The score is 100%. Members then notice that it also searches before replying to "thanks" or rewording a newsletter paragraph.

The eval covers a single direction. A test of whether the agent searches when it should gives a perfect score to an agent that always searches, so it cannot distinguish good judgment from a reflex.

The fix is both-directions coverage: add cases where the agent should not search, and pass those only when no search happens. Small talk and edits to text the member already supplied suit this app. With both groups in the set, an always-search agent no longer scores perfectly.